An IT administrator at a logistics company keeps hearing from staff who want new tools hooked up to Claude. She would like to handle those asks from code and wonders whether Anthropic supports that.

It does, in beta. On December 9, 2026, Anthropic announced in the Claude changelog that admins on Enterprise plans can manage connector requests and list their organization's connectors with the Admin API. The entry is titled "Manage connector requests through the APIs."

Two conditions determine whether she can use the feature. Her company has to be on an Enterprise plan, and it can't be a HIPAA organization, because HIPAA organizations aren't included. If both conditions hold, she can use the Admin API to list connectors and requests and to approve or deny each request.